**So I'm building a little chat app on top of an MCP server, and I'd love a dropdown that suggests document names as people type. I also want to attach a document's text to the message before it goes to Claude. Is that a job for tools?**

Both of those are jobs for resources. In the Model Context Protocol (MCP), resources are the primitive for getting data into your app, and your application code controls when they are fetched. Populating autocomplete options in a UI is one common use, and adding context to messages before sending them to Claude is another. Displaying a list of available documents or files fits as well. Tools are controlled by Claude and exist to extend its capabilities, which is a different need.